"Handles large outputs" is an item in the audit checklist of Anthropic's eval-audit-and-sweep skill (`references/audit.md`, cwc-workshops GitHub repository). It directs Claude to verify that an eval's grader, the code or LLM judge that scores model output, will not truncate, time out or crash on the longest output a model might produce. The checklist names two consequences. Silent clipping of the input leads to wrong scores for long but correct answers, and a crash is an infrastructure failure that should be recorded as one.